**On a Zoom Video SDK for Linux user object, video and screen share come back as two different pipe types, don't they? And what else can I read from a user?**

They share one type. The Zoom plugin's singleton-hierarchy guide in anthropics/knowledge-work-plugins shows both `GetVideoPipe()` and `GetSharePipe()` returning `IZoomVideoSDKRawDataPipe*`, the Level 4 object in the SDK hierarchy that you subscribe to for a user's raw video or share data. The guide lists these methods on `IZoomVideoSDKUser`:

```cpp
const char* getUserName();
const char* getUserGuid();
bool isHost();
bool isManager();

IZoomVideoSDKRawDataPipe* GetVideoPipe();
IZoomVideoSDKAudioStatus* getAudioStatus();
IZoomVideoSDKRawDataPipe* GetSharePipe();
```

The name and GUID are returned as `const char*`, while `isHost()` and `isManager()` return booleans. `getAudioStatus()` gives you an `IZoomVideoSDKAudioStatus*` for that user's audio status.